The `mcp-client-2026-11-21` beta header is a precondition for images from Model Context Protocol (MCP) tools in the Claude Messages API's MCP connector. Its absence has two different effects. When a tool returns a new image, the API always leaves it out and a `text` block appears in its place while the response continues. When the request itself contains an `mcp_tool_result` block with an image, any other `mcp-client` header produces a 400 error.